**Q: Suppose an analyst gave Bridgewater's Investment Analyst Assistant a request that could go several ways. I assume it just picked one and ran the code?**

According to Aaron Linsky, CTO - AI/ML at Bridgewater Associates, it asked first. The Investment Analyst Assistant was an upcoming tool that the asset management firm was building with Claude on Amazon Bedrock, able to generate Python code and output charts and tables. In Anthropic's September 28, 2023 announcement, Linsky said: "When the Investment Analyst Assistant isn't certain about the path to take, it will also ask clarifying questions before attempting to execute." His statement tied the clarifying questions to cases where the assistant was uncertain.